**Q: I searched the Compliance API activity types for "cmek" and missed them. What are the CMEK config events called, and is the check against our KMS recorded?**

Their names use `external_key`. The Claude Compliance API records changes to a CMEK (customer-managed encryption key) external key config as `org_external_key_created`, `org_external_key_updated` and `org_external_key_deleted`. A fourth type, `org_external_key_validated`, records that the config was validated against the customer's KMS (key management service), which is the check you are asking about:

```
GET /v1/compliance/activities?activity_types[]=org_external_key_validated
```

Add the other three names to `activity_types[]` to see creation, updates and deletion alongside validation.